A ski resort's snow-report writer needs to reach the Claude API using its Okta identity, and the developer has typed only the company's Okta domain into the form that asks who signs the tokens. That address is incomplete.

Workload Identity Federation registers the token's signer as a federation issuer, and its `issuer_url` is the URL of the Okta custom authorization server. Okta writes this same URL into the `iss` claim of a service app's access token. It has the form `https://<your-domain>.okta.com/oauth2/<auth-server-id>`, so the server's ID belongs in the path. With Okta's built-in default server, the path is `/oauth2/default`.

For a custom server with its own ID, the registration looks like this:

```json
{
  "name": "okta-prod",
  "issuer_url": "https://acme.okta.com/oauth2/aus1a2b3c4d5e6f7g8h9",
  "jwks": { "type": "discovery" }
}
```